For a chat user to see Claude's answer lengthen on screen as it is written, the text chunks have to travel beyond the server that calls Amazon Bedrock's `converse_stream`. In a real app, the server generally does not print them. It passes each one along to the frontend, which refreshes the display in real time with the growing reply. The transports typically used for that hand-off are WebSockets or Server-Sent Events.